The BusyCal plugin for Claude includes a group of tools for browsing and searching what is in BusyCal on a Mac. Two of them list things: `list_accounts` and `list_calendars`. Three run queries: `query_items`, `query_events` and `query_tasks`. The group also contains `selected_items` and `open_item`. These seven are part of the 21 tools named on the plugin's Claude marketplace listing, alongside others that create, change and delete items.